The `active` flag and the `tab_id` input govern tabs in the Anthropic TypeScript SDK's beta browser toolset, `browser_toolset_20260801`. A driver (your subclass of `BetaAbstractBrowserToolset20260801`) marks exactly one tab `active`, and marks it truthfully. Every member that accepts a `tab_id` must act on that tab. Accuracy matters because `confirm`, the approval callback asked before each call, is shown the tab URL from the driver's last report and not from the browser. Once `new_tab` has run, the new tab has to be the only active one, or the call fails.

```ts
protected override async left_click(ctx: BetaToolsetCallContext, input: Beta.BetaBrowserLeftClickInput) {
  await this.backend.click(input.target, input.tab_id);
}
```